**Seeing full output or the version number in Claude Code**

To watch a Claude Code session turn by turn with complete output, enable verbose logging by launching it as `claude --verbose`. Whatever the `viewMode` setting says, the `--verbose` flag takes precedence over it for that session. To learn which version of Claude Code you have, run `claude -v`, the abbreviation of `claude --version`. Since `-v` reports the version number, verbose logging calls for the long flag.